**Q: So I'm building a chat app on Claude, and I'd love for people to type @ plus a file name and have Claude see that file. I already have an MCP server. How would I structure this?**

Build it on two resources, which are the pieces of a Model Context Protocol (MCP) server that expose data to clients.

The first lists all available documents. Your client reads it when the user types `@`, so it can show the documents for autocomplete. A static URI such as `docs://documents` fits here.

The second fetches the contents of one document, using a URI with a parameter such as `docs://documents/{doc_id}`. When the user submits a message containing a mention like `@document_name`, your app fetches that document and injects its contents into the prompt sent to Claude.